# Comparing Aqua's two versions of stage 1

The Aqua plugin, listed in the Claude plugin marketplace, implements AQUA, short for AI-powered Quality & Unified Application Engineering. Its staged workflow aims at shipped features and accepts either a new project that begins as an idea or an existing codebase. Two items in the plugin are labeled stage 1, one for each kind of beginning.

| | `aqua-discover` | `aqua-adapt` |
|---|---|---|
| Label | AQUA stage 1 | AQUA stage 1 for existing code |
| Purpose | Defines the project | Brings a project that already exists into AQUA |
| Work done | Captures the goal, the problem and the users, then settles the technology direction | Surveys the code |
| Relation to other stages | Precedes stage 2 | Stands in for Discover, Deploy and Init |

With `aqua-discover`, the technology direction can be settled in two ways. If the user has stack preferences, it takes them; the alternative is that it researches options. The questions of goal, problem being solved and users come before that decision.

The larger difference concerns deployment. Stage 2 is `aqua-deploy`, which handles containerization and deployment setup. It decides whether the app runs in Docker, determines where and how the app will be hosted, and collects access to the hosting accounts. Because `aqua-adapt` replaces Deploy along with Discover and Init, it covers more of the early workflow than `aqua-discover` does. Its stated aim is that work on the existing project continues as if AQUA had built it.